An office scheduling bot crashes when someone invites 15 people, because the calendar function raises "Too many attendees (max 10)". The user never learns why the meeting wasn't created.

Claude API tool use has a way to report the failure inside the conversation. The code catches the exception and returns its message in a `tool_result` block, the block that carries tool output, with `is_error: true`. In the Python SDK, `block` is Claude's `tool_use` request, `run_tool` executes it and `tool_results` collects the replies:

```python
try:
    result = run_tool(block.name, block.input)
    tool_results.append({
        "type": "tool_result",
        "tool_use_id": block.id,
        "content": json.dumps(result),
    })
except Exception as exc:
    tool_results.append({
        "type": "tool_result",
        "tool_use_id": block.id,
        "content": str(exc),
        "is_error": True,
    })
```

Claude can then retry with corrected input, ask for clarification or explain the limitation. For this error, the expected reply from `claude-opus-5-6` offers to split the meeting or prioritize 10 people.